Research synthesis and literature review is one of three first pilots recommended in Anthropic's Enterprise AI Transformation Guide for Life Sciences. The guide says Claude synthesizes findings across large bodies of literature, drawing on PubMed, bioRxiv and proprietary databases, and delivers cited, structured insights tied to a specific research question. It states that risk stays low because the work remains assistive and fully reviewable. The motivation it gives is that scientific knowledge doubles every few years and staying current across hundreds of papers by hand is impossible.